**Output tokens keep climbing since we enabled `"drop_block"`**

*Claude API, Claude Fable 5.2. Our code alters the system prompt on each turn, so we set `prefix_mismatch_behavior` to `"drop_block"` (beta header `thinking-binding-controls-2026-08-01`). The errors ended, but usage rose and stayed up. Why?*

Dropping thinking blocks has two costs. Claude Fable 5.2, like other models with preserved thinking, can spend extra output tokens working out reasoning it can no longer read. The drop also invalidates the prompt cache from the first dropped block onward.

Your setup repeats that cost: when something changes on every turn, each turn loses the thinking from earlier turns, so the increase recurs. Run evals on your own workload before relying on `"drop_block"`. The lasting fix is to stop the per-turn change and send updates at the end of the conversation.